**Shared package environments in Claude Science SSH chats**

Shared package environments apply to Claude Science chats that use a machine connected over SSH. With Claude desktop app version 19.28495 or later, new chats that run sandboxed code on the same machine share their package environments. Sharing has two exceptions: it doesn't happen if the machine uses Slurm, the cluster job scheduler, or if the machine uses a network home folder.